Screenwriters using a script-doctor app type things like "rewrite this scene as a farce" and receive whatever Claude produces. Studios want the app's maker, rather than Anthropic, to review what safety monitoring finds. The maker is about to start configuring storage.

It should pause on one point. Enterprise Frontier Safeguards (EFS), in beta for customer traffic on select models, treats offerings differently depending on whether they are promptable. An offering is promptable when end users can send open-ended prompts and get open-ended output. The test in "Promptable and non-promptable offerings" settles the answer, and this app appears to be a yes.

Approval to offer EFS doesn't always extend to promptable offerings, because only some approved companies can offer it for them. If the maker is unsure, it asks Anthropic before beginning setup. The contact is its Anthropic account team, or the Anthropic sales team if it has no account team.